**The `@date` suffix in Google-managed Claude model IDs**

The `@date` suffix appears on the IDs of older models on Claude Models on Google Cloud (Google managed). It is an `@` sign followed by an eight-digit date. Claude Haiku 4.5 uses `claude-haiku-4-5@20251001`. Four deprecated models follow the same format: Claude Opus 4.5 is `claude-opus-4-5@20251101`, Claude Opus 4.1 is `claude-opus-4-1@20250805`, Claude Opus 4 is `claude-opus-4@20250514`, and Claude Sonnet 4 is `claude-sonnet-4@20250514`.